**A sprint ticket that names the wrong component**

A weather-data company reaches Claude through Claude Models on Google Cloud (Anthropic managed). Its backlog has a ticket for a forecast-report agent that reads, "Install the ready-made job runner on our server, half a day."

The ticket needs rewriting. The ready-made runners for self-hosted Claude Managed Agents (beta, header `managed-agents-2026-04-01`) are the `ant` CLI worker and the SDK workers in Python, TypeScript and Go. Users of Claude Models on Google Cloud (Anthropic managed) should implement their own worker instead of using either kind.

The revised ticket covers a worker that calls the Environments Work endpoints directly. Among other duties, it acknowledges work items, sends heartbeats, downloads skills, runs only the tool calls that the session's permission policy allows, returns results as events and stops each item. The SDK workers' source code remains useful as a reference while writing it.